**Q: Our team reaches Claude through more than one cloud. Can Opus 4.8 take in the same amount of text wherever we run it?**

Not everywhere. The limit in question is the context window, the number of tokens the model can work with at once, and for Claude Opus 4.8 it depends on the platform.

On the Claude API, Amazon Bedrock and Google Cloud, Claude Opus 4.8 has a context window of 1M tokens by default. On Microsoft Foundry, the window is 200K tokens, one fifth of that size. A 500K-token input, for instance, falls within the default window on the first three platforms but exceeds the window on Microsoft Foundry, so a team that uses both kinds of platform has two limits to plan around.